An instructional coach tried an AI lesson planner with her teachers in July and is revisiting it as classes resume. She wants to know whether the features they already used have changed or whether the updates are limited to brand-new additions.

For back-to-school in August 2026, Anthropic improved the existing teaching skills in Claude for Teachers in two ways. It made accessibility upgrades to student-facing materials. It also incorporated a lesson preparation step into the lesson planning skill, so planning a lesson with that skill now includes preparing for it. These improvements were announced on August 28, 2026 together with two new skills, Lesson preparation and Check for understanding, which were co-developed with Learning Commons.